Lower cost than continuous monitoring is one reason to run automated checks once an hour; keeping engineers' attention on higher-priority work is the other. Both points come from Carvana's SVP of Engineering and Analytics, Alex Devkar, who was describing how some teams at the online car retailer schedule hourly pipeline and feature-flag checks. The agent running those checks, as Anthropic's case study of Carvana reports, is Claude Tag, which works in Slack.